**Clear browsing data**

**Clear browsing data** is an item in the menu of the **Browser** pane, the built-in browser in Claude Desktop on third-party (3P). Tasks keep the pane's sign-ins and cookies until the user clicks it. Those sign-ins and cookies are held in the app's own browser storage on the device, separate from the user's other browsers.